**Fonts and colors in the frontend-design skill: what are the rules?**

For typography, the frontend-design skill from Anthropic's November 19, 2025 article on creating Skills tells Claude to steer clear of generic fonts like Arial and Inter and choose beautiful, unique, characterful ones instead. It asks for a distinctive display font paired with a refined body font. For color, Claude is to commit to a cohesive aesthetic and keep it consistent through CSS variables. The skill also takes a position on palettes: in its view, dominant colors with sharp accents outperform timid, evenly distributed ones.